**The last result before each `/clear` (Claude Agent SDK cost totals)**

The last result message before a `/clear` holds the total for the turns since the previous reset. This matters in the Claude Agent SDK's streaming input mode, where one `query()` call spans several user turns and `/clear` restarts the running `total_cost_usd`. To total the whole call in TypeScript or Python, add the last result from before each `/clear` to the call's final result. Every other result is superseded by a later one, and that includes the result of the `/clear` turn itself. The sum remains a client-side estimate rather than billing data.